**Shadow mode** is a rollout tool among the **Mode** options of Inference hooks, offered to Claude Enterprise organizations. In this state your AI security server receives whatever you chose to check and returns verdicts, yet a deny blocks nothing, so you can evaluate its decisions on live traffic. Select it before you turn on **Enforce verdicts**. The server is never contacted while **Enforce verdicts** is off, so both settings are needed for the evaluation to run.